A backend developer's literature-review agent worked through short jobs without trouble, then died halfway through a long one when the Claude API refused its next request. She wrapped the call in a retry loop, suspecting a flaky connection.

The cause is the context window, the limit on how many tokens a request can carry. The Claude Cookbook guide to context engineering, published March 20, 2026, explains that earlier models cap at 200K tokens, and on those models the API rejects the next request once context exceeds the limit. An agent without context management stops mid-task and cannot continue past that point.

Her fix is to keep the working set small. The Claude API has first-party support for three ways to do it: compaction (summarizing the conversation), tool-result clearing (dropping old, re-fetchable results) and memory (notes written to persistent external storage).